The `snooze`, `notes` and `merge` paths under `/incidents/{id}` are three PagerDuty incident actions listed by the pagerduty-api skill in Anthropic's claude-tag-plugins repository. Snooze takes a duration in seconds and a notes POST takes the note's content; both require a `From:` header. Notes can also be read with GET. Merge folds the incidents listed in `source_incidents` into `{id}`.

```
POST /incidents/{id}/snooze   {"duration":<seconds>}
POST /incidents/{id}/notes    {"note":{"content":"..."}}
PUT  /incidents/{id}/merge    {"source_incidents":[{"id","type":"incident_reference"},...]}
```